**Fetching the next page of Claude models**

To move forward through the model list on the Claude API, a client repeats its `GET /v1/models` call with the `after_id` query parameter set to the ID that ended the current page. There is no need to dig that ID out of the `data` array of models, since the response already reports it at the top level as `last_id` (a string or null). The call below assumes that value has been saved in `$LAST_ID`:

```bash
curl "https://api.anthropic.com/v1/models?after_id=$LAST_ID" \
    -H 'anthropic-version: 2026-10-21' \
    -H "Authorization: Bearer $ANTHROPIC_API_KEY"
```